**What counts as a kept turn**

A kept turn, for background compaction, is any turn appended to the conversation between sending the compaction request and receiving its summary. Background compaction is a Claude Messages API beta (select models, header `compact-2026-09-04`) in which the conversation continues on its full history, and these turns stay in place after the compaction block. One warning applies to applications that send thinking blocks back on a model with preserved thinking: the thinking inside kept turns is valid only for as long as the conditions for kept thinking hold.